A podcast-hosting company has two web apps that offer Claude account login. The creator dashboard uses NextAuth.js v4, and the listener site uses `openid-client` v5. Both expect RS256 and reject the tokens they receive.

Anthropic signs ID tokens from Sign in with Claude (a Beta Service) with ES256 until the app is switched to RS256 in the Claude Console. Both libraries can be told to accept ES256, and they share one setting name: `id_token_signed_response_alg`, with the value `ES256`. The location differs.

- In `openid-client` v5, the setting goes in the client's metadata.
- In NextAuth.js v4, it goes in the provider's `client` option.

Setting `id_token_signed_response_alg` changes only what the library accepts. Anthropic goes on signing with ES256, which now matches what the dashboard and the listener site expect.